A consultant advising a chain of fitness studios has been handed ad invoices, website analytics and a sales database. Her client asks which channels and campaigns really bring in paying business, and no one of those three records answers that alone.

The Windsor.ai for CRM & Pipeline plugin for Claude includes `blended-revenue-analyst` for this task. It joins ad spend with GA4 (Google Analytics 4) data and CRM (customer relationship management) data through Windsor.ai. The purpose of the join is to show which channels and campaigns produce leads, deals and won revenue. It uses measures such as cost per lead, cost per opportunity and cost per won deal. With these, the consultant can compare the studios' channels and campaigns by what each costs at the lead, opportunity and won deal stages.